**Q: Deny vs. mask for credential files in Claude Code: what's the difference? I tried mask on my Mac and the file just can't be read.**

That is expected on macOS. In `sandbox.credentials.files`, `"mode": "deny"` blocks reads of the path from inside the sandbox. `"mode": "mask"` does something subtler on Linux and WSL2: sandboxed commands see a sentinel copy, a placeholder version of the file, and the sandbox proxy swaps the real value back in on outbound requests.

On macOS, a masked file is simply unreadable in the sandbox. When filesystem isolation is on, Claude Code applies the `mask` entry as `deny` before the `extract` or `decode` fields, which select what to mask, ever run.